**`claude_code.hook_execution_complete`**

`claude_code.hook_execution_complete` is the OpenTelemetry log event showing that Claude Code ran the hooks for an event. Its attributes are `hook_event`, `hook_name`, `num_success`, `num_blocking` and `num_non_blocking_error`. `hook_name` combines the event and the tool, as in `PreToolUse:Write`. An admin checking a hook delivered from the Enterprise Admin Console filters these records to the hook's `hook_event` and totals each of the three counts for every `host.name`. The counts arrive as text and need converting to numbers before they are added. They cover all hooks for the event together.